**Q: Is `mimeType` mandatory on MCP icons? I've been assuming clients reject an icon without it.**

It is optional. In the Model Context Protocol proposal SEP-973 (created 2025-07-15), the `mimeType` property of an `Icon` is an override for cases where the server's MIME type is missing or generic. A MIME type is the label that identifies a file's format. When you set the property, it should be a valid MIME type for the icon file, such as "image/png" or "image/svg+xml". In TypeScript, with a placeholder URL:

```typescript
const icon: Icon = {
  src: "https://example.com/logo",
  mimeType: "image/png",
};
```

Only `src` is required on an `Icon`. SEP-973 records the accepted design, and the current MCP specification takes precedence.